A common slip happens when code appends an extra document, such as an appendix, to a Claude API request whose other documents are already set up for cited answers. If the new block lacks the setting, the request now mixes enabled and non-enabled documents, which the API does not allow. The fix is consistency across the request: every document needs `citations.enabled=true`, written in Python as `"citations": {"enabled": True}`, the switch for the citations feature.